`Client`, `MessageCreateParams`, `MessageParam` and `Model` are the four imports behind a basic request in the Anthropic Rust SDK (beta). `Client` sits at the crate root, while the other three live under `types::messages`:

```rust
use anthropic::{
    Client,
    types::messages::{MessageCreateParams, MessageParam, Model},
};
```

`Model` supplies the Claude model as a typed value, so a request can name it with `.model(Model::ClaudeOpus5_6)` on the parameter builder.